Progress updates are notes that a model writes between tool calls. In the Messages API, Claude Sonnet 5, Sonnet 4.6, Sonnet 4.5, Sonnet 4, Haiku 5.5 and Haiku 4.5 return them in `text` blocks. Claude Sonnet 5.6 puts any update longer than a sentence or two in a `thinking` block, which has no text by default, so the interface stops showing it. An interface that displayed updates on Claude Sonnet 5.5 using the `between_tools` thinking type loses them too.